The marketing coordinator at a regional theater is preparing a season launch. He needs short web addresses that carry the theater's brand, a way to find the ones already made, numbers on how many people clicked, and notifications sent to another system when clicks happen. He wonders how much of this he can do from Claude.

Connecting Linkly, a link-management and analytics platform, to Claude covers five kinds of work. He can create branded short links, look up and search his links, read click analytics, manage custom domains, and configure click webhooks, which are automated notifications triggered by clicks. All of it takes place within his authenticated Linkly workspace, the one he reaches by signing in with Linkly. He sets it up by choosing "Add to Claude" on Linkly's Claude marketplace page and signing in with Linkly via OAuth.